Mei-Ling wrote a server that asks for a GitHub username before opening an issue. She made it strict: any field it didn't ask for causes a rejection. Now one client, which attaches an extra value to its answers, cannot finish the task at all, even though the username is present and correct.

Her server follows the Multi Round-Trip Requests (MRTR) pattern of the Model Context Protocol (MCP), version 2026-07-28. In that pattern the client sends the user's answers back in an `InputResponses` object when it retries the request. The guidance for unexpected extras is tolerance: when `InputResponses` contains additional parameters, the server SHOULD ignore whatever it does not recognize or need. Mei-Ling should still confirm that the object is valid and parseable, read the username she requested, skip the surplus value, and complete the `tools/call`.